**So I've got a clock and my git branch in my Claude Code status line, and they both freeze while the main session sits there waiting on background subagents. Any fix?**

Set `refreshInterval`. The status line script normally re-runs on events such as a new assistant message, and those event-driven triggers can go quiet when the main session is idle, for example while a coordinator waits on background subagents. `refreshInterval` also re-runs the command on a fixed timer, which keeps time-based or externally-sourced segments current through idle periods. The value is in seconds, with a minimum of `1`:

```json
{
  "statusLine": {
    "type": "command",
    "command": "~/.claude/statusline.sh",
    "refreshInterval": 5
  }
}
```

The timer works in addition to the event-driven updates.